# How to rename a Claude Tag Bundle with the Claude API

A Claude Tag Bundle is a named set of access that Claude uses in Slack. The beta Update Bundle endpoint of the Claude API can rename one while leaving its other text alone.

**1. Get the identifier.** Put the Bundle's ID in `BUNDLE_ID`. It is a string starting with `capp_`, and it fills the `bundle_id` path parameter.

**2. Choose a valid name.** The `display_name` value must be one line, must not be blank, and may be up to 200 bytes long in UTF-8. Uniqueness is not required, so another Bundle may already carry the same name.

**3. Start from the basic call.**

```bash
curl https://api.anthropic.com/v1/organizations/claude_tag/bundles/$BUNDLE_ID \
    -H 'Content-Type: application/json' \
    -H 'anthropic-version: 2026-10-21' \
    -H 'anthropic-beta: experimental-claude-tag-2026-10-21' \
    -H "Authorization: Bearer $ANTHROPIC_API_KEY" \
    -d '{}'
```

**4. Replace the empty body with the new name.**

```bash
    -d '{"display_name": "Release engineering"}'
```

The update is partial. All three body parameters (`display_name`, `description` and `instructions`) are optional, and any that you omit keep their current values. A rename needs only `display_name`. Avoid adding `description` or `instructions` as placeholders set to null or an empty string, since either value clears the field.

**5. Check the response.** A 200 response carries the `BetaClaudeTagBundle` object, with `id`, `created_at`, `description`, `display_name`, `instructions`, `type` and `updated_at`. The `type` value is `"bundle"`. Confirm that `display_name` shows the new name, and compare `id` with `BUNDLE_ID`, because a name that two Bundles share cannot tell them apart.